# Preparing an access request for workload authorization grants

An organization can't use workload authorization grants (WAG) until it asks for them. WAG is the part of agent identity in Claude Managed Agents that lets an agent reach an MCP server as itself, with no secret to store. The request form is at https://claude.com/form/workload-authorization-grants. Settle three points before filling it in.

**Will an identity provider decide which agents get access?** That capability is itself in beta. State the name of your provider in the request, because that is how you receive integration details.

**Where will the feature run?** WAG is offered on the Claude API through the Managed Agents API. It's in beta on all models, so the choice of model doesn't change its status. Requests need the beta header `managed-agents-2026-04-01`.

**What are the data handling terms?** They apply to `/v1/agents`, `/v1/sessions` and `/v1/environments`:

| Program | Status |
| --- | --- |
| Zero data retention (ZDR) | Not eligible, except for self-hosted Managed Agents under Legacy ZDR |
| HIPAA | Not eligible, which holds for all Managed Agents sub-features |

Sessions are stateful resources, and a transcript persists until you delete it.

Access is one prerequisite among several. You also need an MCP server that supports WAG, an agent that declares that server, and permission to create vaults and credentials in the workspace where your agents run.